# Decision guide: setting `user_profile_id` on an Anthropic external key

The `anthropic_external_key` resource of the Anthropic Terraform provider (public beta, source `anthropics/anthropic`) manages a CMEK (customer-managed encryption key) config at the level of the caller's organization, and workspaces attach to that config. Its optional `user_profile_id` argument binds the key to a user profile, which represents one of your customers. The choice is permanent for a given key, so it is made at creation.

**Is the key a customer's?** Set `user_profile_id` to that customer's user profile. The bound key can then be attached only to a Workspace with the same user profile, and the binding cannot be changed later. Never omit the field for a customer's key.

**Is the key your organization's own?** This is the only case in which the field should be omitted. A key created without a user profile ID cannot be attached to a Workspace that has a user profile, and no ID can be added to the key afterward.

**Do you need a key for another user profile?** Declare another `anthropic_external_key` resource.

**Are you about to edit the value on an existing resource?** The argument cannot be updated in place, so Terraform replaces the key by destroying and re-creating it. The API refuses to delete a key that any workspace, active or archived, has as its `external_key_id`. For such a key the plan displays a replacement, the apply fails at the delete step, and both the key and the workspace stay as they are.